**`startVideo()` HD options in the Zoom Video SDK for Web**

`stream.startVideo()` accepts options that raise the camera to HD, according to the Video SDK Web reference in the partner-built Zoom plugin (anthropics/knowledge-work-plugins). Passing `{ hd: true }` starts video at 720p, and adding `fullHd: true` starts it at Full HD, 1080p. Subscribing to a user's video at a chosen quality is a separate call, `attachVideo()`. Here `stream` is the media stream from `client.getMediaStream()`, which works only after the client has joined the session.

```javascript
await stream.startVideo({ hd: true });
await stream.startVideo({ hd: true, fullHd: true });
await stream.attachVideo(userId, VideoQuality.Video_720P);
```